# How to Connect an Existing SPIRE Deployment to the Claude API

This guide assumes that you already run SPIRE, the open-source reference implementation of the SPIFFE workload identity standard, together with its OIDC Discovery Provider. The goal is to authenticate a workload to the Claude API through Anthropic's Workload Identity Federation (WIF). The workload's credential is a JWT-SVID, a signed JWT that carries its SPIFFE ID.

## Check your access

Confirm that you have permission to create service accounts, federation issuers, and federation rules in the Claude Console for your Anthropic organization.

## Prepare SPIRE

Three things are needed on the SPIRE side.

1. Set `jwt_issuer` on SPIRE Server so that it matches the discovery URL. This excerpt shows only the relevant settings:

   ```text
   server {
       trust_domain = "prod.example.com"
       jwt_issuer   = "https://oidc-discovery.prod.example.com"
   }
   ```

2. Create a registration entry for the workload that calls the Claude API.
3. Give the workload a way to fetch a JWT-SVID with the Anthropic audience. That audience is always `https://api.anthropic.com`. With spiffe-helper, put it in `jwt_audience`. With the Workload API, pass it in the `FetchJWTSVID` call.

## Configure Anthropic and exchange the token

1. Register the OIDC discovery URL as a federation issuer.
2. Write a federation rule that matches the workload's SPIFFE ID, and use `https://api.anthropic.com` in the rule's `audience` matcher.
3. Have the workload present its JWT-SVID to Anthropic's token-exchange endpoint.